A freelancer maintaining an aquarium's ticketing site has two notes files for Claude Code. One describes how she likes commit messages written on any job. The other explains this site's seasonal pricing module. She keeps pasting whichever one applies.

Each note can become a custom Agent Skill, which in Claude Code is a directory containing a `SKILL.md` file. Where the directory sits marks it as personal or project-level:

```
~/.claude/skills/commit-style/SKILL.md       (personal)
.claude/skills/seasonal-pricing/SKILL.md     (project)
```

Her commit habits go under `~/.claude/skills/`, and the pricing guide goes under the project's `.claude/skills/`. Each `SKILL.md` opens with YAML frontmatter holding a `name` and a `description` that says what the Skill does and when to use it. Claude Code then finds both Skills and applies them automatically when a request matches.